Following an older video, Aisha has started the browser tester for her Python MCP server, which manages bookings for a yoga studio. The video tells her to click "Connect", but she can't find that button anywhere on her screen.

Her screen and the video show different versions of the MCP Inspector, the testing interface built into the Python MCP SDK. The "Connect" button belonged to version 1. Running `mcp dev mcp_server.py` now starts version 2, where the server appears as a card with a switch on it. To connect, Aisha turns on the switch on her server's card.

Two other labels will differ from the video as she continues. In version 2 the Tools tab lists her tools without a "List Tools" button, and the button once called "Run Tool" is named "Execute Tool".